**Q: I maintain an MCP server. MCP Apps is a Claude-only feature, so any UI I build with it is locked to Claude. Is that accurate?**

No. MCP Apps is an extension to the Model Context Protocol (MCP), the open standard for connecting tools to AI applications. Anthropic, which called it a new extension on January 26, 2026, said it lets any MCP server deliver interactive connectors with a rich user interface "within any supporting AI product—not just Claude." The condition is in the word "supporting": the AI product has to support the extension. Claude uses MCP Apps for its interactive connectors. The extension's own announcement was titled "MCP Apps - The First Official MCP Extension."